**Which Compose services need the forward proxy line**

Behind a forward proxy, two services of a Docker Compose MCP tunnel in Claude Enterprise need a line such as `HTTPS_PROXY: http://proxy.example.corp:3128`. One is `tunnel-client`. The other is `setup`, unless you removed it because you supply your own server certificate, in which case there is nothing to change for it. The client's definition comes with the right key, whereas `setup` needs it created:

```yaml
    environment:
      HTTPS_PROXY: http://proxy.example.corp:3128
```

In both services, the line sits under `environment`.